An open changes pane in Claude Code ends on the latest state even when it pauses after a slow fetch, because whatever changed during the pause is read at its end. Five actions bypass the pause: opening the pane, running `/diff`, switching the base, `/clear` and `/resume`. Each of them still lines up behind any fetch in progress. An automatic open, one that nobody requested, gets the bypass on its first ask alone. These rules govern the slow-fetch wait in the diff mod, the plugin behind `/diff`.